**Q: Our Helm deployment of the Claude Enterprise MCP tunnel stack has to sit right at the tunnel client limit. Anything to adjust before I push a new route?**

Yes, change the install's rollout strategy. That adjustment is called for when a Helm install of the MCP tunnel stack must run at the tunnel client limit, as yours does.

Deploying the new route or setting itself goes through the procedure for applying a change. Helm commands for the stack use `values.yaml` and the name `mcp-tunnel` unless a step says otherwise, so substitute your install's name if it differs. Chart values and proxy settings are listed at https://platform.claude.com/docs/en/agents-and-tools/mcp-tunnels/claude-enterprise/configuration, and credential lifetimes and maximums are at https://platform.claude.com/docs/en/agents-and-tools/mcp-tunnels/claude-enterprise/limits.